A ferry operator's crew-rostering assistant has run for a year on Anthropic's hosted Claude Managed Agents service, and the team now plans to move it to a self-hosted Claude Managed Agents server. The project plan allots one afternoon: change the base URL, change the API key, ship.

Those two changes do redirect the client, because the self-hosted server has the same API. They don't guarantee that every feature behaves the same way. Some features need a server setting first: web tools must be turned on, and MCP server hosts must be on an allowlist. Some hosted examples need an edit before they run. Some features are missing, such as outcomes and the prebuilt skills in the hosted examples.

Before moving an existing application, the team should read Anthropic's documented differences from the hosted service and compare them with each feature that the rostering assistant uses.